# Attaching and Detaching in the Zoom Phone API: A Comparison

Several Zoom Phone API resources link one thing to another. The Phone reference in the Zoom plugin of Anthropic's knowledge-work-plugins repository shows a shared pattern: POST creates the link and DELETE removes it. The paths differ in whether the DELETE request names the item being removed.

| Relationship | Attach | Detach |
|---|---|---|
| Entity on a device | `POST /phone/devices/{deviceId}/extensions` | `DELETE /phone/devices/{deviceId}/extensions/{extensionId}` |
| Number on a user | `POST /phone/users/{userId}/phone_numbers` | `DELETE /phone/users/{userId}/phone_numbers/{phoneNumberId}` |
| Private directory member | `POST /phone/private_directory/members` | `DELETE /phone/private_directory/members/{extensionId}` |
| Role member | `POST /phone/roles/{roleId}/members` | `DELETE /phone/roles/{roleId}/members` |
| Role target | `POST /phone/roles/{roleId}/targets` | `DELETE /phone/roles/{roleId}/targets` |

In the first three rows, the detach path ends in an ID. Devices use `addExtensionsToADevice` to assign an entity and `deleteExtensionFromADevice` to unassign it. Users receive a number through `assignPhoneNumber` and lose it through `UnassignPhoneNumber`. The private directory gains members through `addMembersToAPrivateDirectory` and drops one through `removeAMemberFromAPrivateDirectory`. Devices and the private directory both use `{extensionId}` as that final segment.

The two role rows use an identical path for attaching and detaching. Members are handled by `AddRoleMembers` and `DelRoleMembers`, and targets by `AddPhoneRoleTargets` and `DeletePhoneRoleTargets`. A GET on those same paths lists them, through `ListRoleMembers` and `ListPhoneRoleTargets`.

The private directory adds two operations beyond attach and detach. `GET /phone/private_directory/members` lists members (`listPrivateDirectoryMembers`), and `PATCH /phone/private_directory/members/{extensionId}` updates one (`updateAPrivateDirectoryMember`).